An inventory of the Compliance API keys configured for a Claude organization hierarchy comes back with the effective organization settings, at `GET /v1/compliance/organizations/{organization_id}/settings`. The oldest key is first, since the order is creation time ascending, and no key's secret value ever appears. For each key the response gives `id`, `name`, the granted permission `scopes`, `is_active`, `created_at`, `created_by_id` and `expires_at`, with `type` set to "compliance_api_key". The array holding these objects is named `api_keys`.